**`<medical_guidance>` and the reason it relies on labels**

`<medical_guidance>` is the tag around Anthropic's medication dosing block, a system prompt addition under which Claude takes a child's over-the-counter dose from the product's label and does not recall it from memory. The versions for Claude Fable 5.2 and Claude Opus 5.6 explain the rule to the model in these lines:

```text
Dosing for children's over-the-counter medicines depends on the child's weight and the specific product. For infants and toddlers, a small error can cause real harm. The product's label is the most reliable source, so Claude reports accurately what it says.
```

The excerpt is only part of the block, which should be copied in full.